**Q: We run a bot that joins Zoom meetings hosted by other companies through the web SDK. What changes for us in 2026?**

Beginning March 2, 2026, apps joining Zoom meetings outside their own account must be authorized. That is the requirement as stated by the `zoom-meeting-sdk-web` skill, part of the partner-built Zoom plugin in the anthropics/knowledge-work-plugins repository. For the Zoom Meeting SDK for Web, the skill gives two options. The first is an App Privilege Token (OBF), which it recommends for bots such as yours and which goes into `ZoomMtg.join` as `obfToken`. The second is a ZAK token, meant for host operations and passed as `zak`.

```javascript
// App Privilege Token (OBF), recommended for bots
ZoomMtg.join({
  ...
  obfToken: 'your-app-privilege-token'
});

// ZAK token, for host operations
ZoomMtg.join({
  ...
  zak: 'host-zak-token'
});
```